An illustrator named Keiko sells downloadable brush sets and has her designs printed on shirts only when someone orders one. A gift shop abroad has now asked about buying in bulk. She wants to know whether one platform fits such a mixed business.

The listing for the Shopify plugin in the Claude marketplace answers with two lists. It states that Shopify supports selling online, in person, B2B (business to business), on marketplaces and internationally. It also names the businesses that Shopify suits: those that run print on demand, sell digital products, operate an online boutique, dropship or serve wholesale buyers. For these, the listing says, "Shopify gives you the foundation to build, sell, and grow."

Keiko's shirts are print on demand, her brush sets are digital products, and the overseas gift shop is a wholesale buyer reached through B2B and international selling.